A site reliability engineer named Dana looks after a hotel booking assistant written in C#. To see where slow requests spend their time, her team wrapped every Claude call in hand-written stopwatch code and logged the results, and new calls keep getting added without the wrapper.

The Anthropic C# SDK can report traces itself. Version 0.6.0 of its Anthropic.Aws package, released on 2026-10-14, added native support for OpenTelemetry tracing to the client. OpenTelemetry tracing records operations as spans, and native support means that the SDK produces its own. Dana upgrades Anthropic.Aws to a version with this feature and adds the `com.anthropic.sdk.csharp*` source to the application's tracer provider, which is the step that gets the SDK's spans. If she later wants tracing off, she can initialize the client with `OpenTelemetry = false` or set `ANTHROPIC_OPEN_TELEMETRY=false`.